`$block->signature` is a property of `ThinkingBlock` (`Anthropic\Messages\ThinkingBlock`), the Anthropic PHP SDK class for a block of Claude's extended thinking. Its value is an opaque string. When an application passes thinking blocks back to the Claude API in a multi-turn conversation, the signature must be preserved verbatim, exactly as it arrived in the response.

```php
if ($block instanceof ThinkingBlock) {
    $signature = $block->signature; // keep verbatim
}
```